**Q: Skip the multipliers, please. In dollars, what does a million cached tokens cost to read on the Fable, Mythos, Opus and Sonnet models?**

These are the Claude "cache hits and refreshes" rates, charged for reading a prompt prefix from the prompt cache, in USD per million tokens:

| Rate | Claude models |
| :-- | :-- |
| $0.10 | Sonnet 5.6, Sonnet 5.5 |
| $0.20 | Fable 5.2, Mythos 5.2, Opus 5.6, Opus 5.5, Sonnet 5 |
| $0.25 | Fable 5.1, Mythos 5.1 |
| $0.30 | Sonnet 4.6, Sonnet 4.5, Sonnet 4 |
| $0.50 | Opus 5, 4.8, 4.7, 4.6, 4.5 |
| $1 | Fable 5, Mythos 5 |
| $1.50 | Opus 4.1, Opus 4 |

The Mythos models are limited availability. Opus 4.1, Opus 4, Sonnet 4.5 and Sonnet 4 are retired except on some cloud platforms.